Pasting data into a template's placeholder box and leaving the box in place is not accepted in a finished pitch deck, and a colored instruction box may not survive into the output either. Such boxes hold guidance text about what to create, and they have to be removed or reformatted before the deck is delivered. The requirement appears in the Final Quality Checklist of the pitch-deck skill, part of the Pitch Agent plugin in Anthropic's anthropics/financial-services repository.